**Briefing: Zapia's scale and the stack behind it**

*Subject.* Zapia is an AI assistant from the startup BrainLogic that helps Latin American consumers shop and get support through messaging apps like WhatsApp. It uses Claude on Google Cloud. The figures below are those reported in Anthropic's customer case study.

*Results.* Zapia grew by 2.5 million users across Latin America in its first year. More than 90% of user feedback was positive, and the service handled hundreds of thousands of messages per hour.

*Platform choice.* The case study attributes BrainLogic's decision to a combination of strengths: Claude's multilingual support and advanced reasoning on one side, and Google Cloud's scalability, flexibility and reliability on the other.

*Infrastructure.* To develop and scale the product, the team used Google Cloud services such as Cloud Run and Cloud Firestore. BrainLogic's engineering team was lean, and Google Cloud's integrated observability and monitoring tools helped it keep performance high as usage rose rapidly. Juan Olloniego, Head of Engineering, said: "Having Claude on Google Cloud makes it faster to call other APIs and services."

*Cost control.* Most traffic went to Claude Haiku, which the case study calls the smallest and fastest model in the Claude family, without giving a version number. The aim was quick responses at a controlled cost. CTO Nicolás Loeff explained: "The smaller models like Haiku handle almost 99% of the traffic." He added that the team spends a lot of energy trying to handle as much traffic as possible in each layer to control costs.